A CSV file that carries each respondent's email address is the export format for answers to Claude Enterprise surveys. Before any export, answers show up as members submit them. This is how results work in in-app surveys, the generally available Claude Enterprise feature in which admins choose the questions and members reply on a short card.